According to its own description, write-spec, a skill in Anthropic's product-management plugin, is meant for four situations. The first is turning a vague idea or a user request into a structured document. The second is scoping a feature with goals and non-goals. The third is defining success metrics and acceptance criteria, and the fourth is breaking a big ask into a phased spec.